Resuming an interrupted Claude eval run gets blocked when failed attempts have been written into `results.jsonl`, because each such row occupies the `(case, rep)` slot for that repetition of that case. Those rows also count a plumbing problem against the model. The remedy is to route attempts with no scorable output somewhere else, tagged as a timeout, a served-model mismatch or a harness/serving error. That destination is a sidecar file named `errors.jsonl`, and the tag is the attempt's failure class.